Before sending her server list to a new teammate, Noor wonders what the file contains. She configured one server with an API key in a custom header, another with an OAuth client secret, and a local one with environment variables.

The MCP Inspector web client treats these values differently. Headers entered in **Server Settings** are saved in the catalog (the server list file, by default `~/.mcp-inspector/mcp.json`) exactly as written, so her API key is readable there. OAuth client secrets and the `env:` values of stdio servers go to the Inspector's secret store instead. Noor should remove the header value from the copy she sends. To learn which secret store holds the other values, she reads the footer at the bottom of Server Settings, which names the store in use.